Kwame's merge request on GitLab is set to go in by itself. He then spotted a typo, fixed it locally, and worries that the old version will merge without the correction.

Claude Code's `/ship` command, which opens pull requests and merge requests, flags this case. The messages `may land merge request` and `may land pull request` mean that the request is already open and the host may merge it by itself, as with auto-merge on.

To keep it from merging without the newer work, Kwame first stops the automatic merge. The step depends on the host:

- On GitLab, he turns off auto-merge.
- On Azure DevOps, he cancels auto-complete.
- On bitbucket.org, he removes the pull request from the merge queue.

Then he commits the newer work and pushes it from his shell:

```
git push <remote> <branch>
```